**My script for checking Claude API federation passes `-output json` to spire-agent, but one of our hosts has a version without that flag. How do I handle both?**

Use a different filter for each case. Where `-output json` exists, `spire-agent api fetch jwt` returns a JSON array of two elements, the SVID response and the bundle response. The bare JWT-SVID (the signed SPIFFE identity token) sits in the first:

```bash
spire-agent api fetch jwt -audience https://api.anthropic.com \
  -socketPath /run/spire/sockets/agent.sock -output json \
 | jq -r '.[0].svids[0].svid'
```

A SPIRE version with no `-output` flag prints a labeled block instead. Pull the token line out with `awk`:

```bash
spire-agent api fetch jwt -audience https://api.anthropic.com \
  -socketPath /run/spire/sockets/agent.sock \
 | awk '/^[[:space:]]*eyJ/{print $1; exit}'
```

Either result is the token whose claims you then decode and compare with your Anthropic Workload Identity Federation rule.